Claude Cowork's features are available from any conversation in unified Claude, the experience where chat and Cowork share one conversation, apart from that experience's limits (for example, **Branching** isn't available and **Add from GitHub** isn't supported). If you used Cowork earlier, your connectors, skills, artifacts, and files carry over. Existing Cowork tasks open as they did before, so you can continue them, and they're listed alongside your chats in **Recents** at claude.ai/chats.